**Q: Before I send AWS setup commands to a customer for their EFS bucket, do I need to paste in our organization ID and their user profile ID by hand?**

No. For an Amazon S3 customer-held bucket with Enterprise Frontier Safeguards (EFS), the commands in the Create in AWS step of the **Connect storage** dialog box already carry both values: your platform's organization ID and the customer's user profile ID.

The file from that step is also the only one that your customer should run. The CloudFormation template and Terraform file reproduced in Anthropic's documentation are review copies, and a setup built from them fails **Test setup**. Send the customer what the Create in AWS step gives you.